Timing matters for settings added after an upgrade of self-hosted Claude Managed Agents: a few, such as TLS for the egress gateway, must be undone before the new release stops running, and you should write down each one that you undo. To learn the rollback steps for a given setting, look it up in the documentation that ships in the new archive. For additional work tied to leaving each release, check the changelog in that same archive.